**`COMPOSE_FILE` and the console on a self-hosted Claude Managed Agents server**

`COMPOSE_FILE=docker-compose.yml:docker-compose.oidc.yml` is the setting used when trying the console on a self-hosted Claude Managed Agents server run with Docker Compose. That console lets you open a session on your server. If the shell doesn't keep variables between commands, put the setting in front of each `docker compose` command from the console step on, as in this example:

```bash
COMPOSE_FILE=docker-compose.yml:docker-compose.oidc.yml docker compose logs -f cma-server
```